**Q: How does the markdown outline map to the teacher plan's `sections` in the k12-lesson-differentiation social studies reference?**

In Anthropic's `k12-lesson-differentiation` skill, the outline defines both the content and the order of the `sections` in the teacher plan document (`id: teacher_plan`). Each `##` heading becomes one section, and the body under that heading becomes the section's blocks. Headings such as these would each produce their own section:

```markdown
## Learning Objective
## Differentiation Overview
## Tier Design
```

The reference also says which block type to use for certain content. The standard, the misconceptions and the exit ticket go in `from_shared` blocks, while the outline's bold fields go in `labeled` blocks.